**A truncated or missing summary after switching to Claude Opus 5.6**

A summary that stops partway or never appears can result from a `max_tokens` value that is too low. A limit that was sufficient on Claude Opus 5.5 may fall short on Claude Opus 5.6, because the newer model's summaries run longer. Setting the limit with enough space for the summary addresses the problem. The feature involved is compaction, which is in beta on Claude Platform.